**Q: I'm new to building agents on the Claude API and I'm trying to work out costs. When I pass Claude's thinking back along with a tool result, do I pay for it?**

Yes. Thinking from earlier requests of the same turn is billed as input on the later requests of that turn. A turn is the whole tool loop, however many requests it needs, and its earlier thinking stays in the context on every model.

```text
User:      What's the weather in Paris?
Assistant: [thinking] [tool_use: get_weather]
User:      [tool_result: 20°C, sunny]
Assistant: [thinking] [text: It's 20°C and sunny in Paris.]
```

In this exchange, the first `thinking` block is input to the second request. Removing all thinking blocks to save money makes Claude lose that reasoning, even when no error appears.